**A Claude API whose shapes can change without deprecation**

Stable Claude API endpoints come with a deprecation period, but code that works with dreams cannot count on one. Dreams are asynchronous jobs that write a reorganized version of a memory store, and the shapes of their requests and responses are volatile. A client that parses the `BetaDream` response may therefore see its structure change with no such period. The reason is the API's status: the Dreams API is in research preview.